**How do I stop a connector's task board from popping up in my Claude chats without losing the connector?**

Block the tool that opens it. That board comes from an interactive connector, which is a connector that displays the connected service's own app inside a Claude conversation. The app is opened by one of the connector's tools, and setting that tool's permission to **Blocked** keeps the app out of your conversations.

Blocking has a cost: Claude can't use a blocked tool at all. A request that used to bring up the app, such as "Show my open tasks", may get no answer. The connector's other tools keep working, so Claude can still use those for you.